**Q: I've run identity provisioning for years. Can group mappings drive limits in Claude for Government, and if so, which ones?**

They can. Claude for Government administrators can use SCIM (System for Cross-domain Identity Management) group mappings to set three controls for specific seat tiers: rate limits, dollar caps and allowed models. Seat tiers are the categories of seat that program offices can define for themselves, with spend and model limits, as an alternative to standard seats. Anthropic listed SCIM group mappings among the administration features in its July 7, 2026 announcement of Claude Code and Claude Cowork in Claude for Government Desktop.